**Enabling `advisor_20260301` alongside the computer tool**

`advisor_20260301` is the tool type for the Claude API's advisor tool (beta), which lets an executor model consult a higher-intelligence model. In Anthropic's May 13, 2026 example, `claude-sonnet-4-6` is the executor, `claude-opus-4-7` is the advisor, and a `computer_20251124` tool named "computer" is set to 1280 by 720.

```python
response = client.beta.messages.create(
    model="claude-sonnet-4-6",
    max_tokens=16000,
    betas=["advisor-tool-2026-03-01", "computer-use-2025-11-24"],
    tools=[
        {
            "type": "advisor_20260301",
            "name": "advisor",
            "model": "claude-opus-4-7",
        },
        {
            "type": "computer_20251124",
            "name": "computer",
            "display_width_px": 1280,
            "display_height_px": 720,
        },
    ],
    messages=[...],
)
```